A finance analyst named Tomás is forecasting his company's spending on Claude. The engineers plan some very large requests, and his spreadsheet has an empty column for a size-based rate increase. He needs the figure to put there.

No such figure applies. When Anthropic made the 1M-token context window generally available, it said standard pricing covered the full window: $5/$25 per million tokens for Claude Opus 4.6 and $3/$15 per million tokens for Claude Sonnet 4.6. There was no multiplier. Anthropic's example was that a 900K-token request is billed at the same per-token rate as a 9K one. The larger request still contains a hundred times as many tokens to pay for, but each token is charged at the same rate. Tomás can delete the column and use one set of rates per model.